A newly hired in-house counsel at a retail chain wants a quick answer about handling a dismissal, but the setup she just started asks about her company before offering any advice. She wonders why.

She is running the cold-start-interview skill of the employment-legal plugin, part of Anthropic's claude-for-legal repository. The skill scripts Claude's opening words: "Employment law is the practice area where "it depends" is most often the honest answer. I need your map before I can tell you anything useful — where are your people, and what have you already dealt with?"

The skill's reasoning is that employment law is jurisdictional, so the right answer in Texas can be the wrong answer in California. She moves forward by answering the interview, which she started with:

```
/employment-legal:cold-start-interview
```